Finding information about a child welfare case can mean searching through hundreds of pages of documents. Binti offers social workers an alternative in which they ask about the case in natural language and get an answer with its sources cited every time, along with feedback mechanisms intended for continuous improvement. This Claude-powered feature, described in Anthropic's customer case study, is named Chat with Binti AI.